**Q: I'm fairly new to the Claude API, and I was about to write some code that catches a refusal and resends the request to a different model. A teammate told me the API can pick the model and do the retry for me. Is she right?**

Yes. The `fallbacks` parameter has a `"default"` mode, announced in beta on July 24, 2026, that lets the Claude API pick the fallback model after a refusal. Anthropic's stated benefit is that you don't have to choose models or write retry logic. The API retries the declined request on the model that Anthropic recommends for its refusal category. Two conditions apply: the mode needs the `server-side-fallback-2026-07-01` header, and the refusal stands when a category has no recommended fallback.